**I run a small shop and I'm curious what actually changes if I hook Shopify up to the social-content-engine skill.**

Your product data starts moving into posts on its own. The social-content-engine skill belongs to Anthropic's small-business plugin, in the GitHub repository anthropics/knowledge-work-plugins, and it ships with a Shopify reference file. According to that reference, once Shopify is connected, product photos, titles, descriptions and prices go directly into design fields and captions. The reference says this eliminates the two steps where owners tend to give up: searching for a usable photo, and typing a price in by hand and then getting it wrong.